**A subfolder stays blocked despite an exception**

Aiko, a platform engineer, has a `secrets` directory that also holds a `public` subfolder of certificates her deploy scripts reference. She wants Claude Code to read that subfolder and nothing else in the directory, so she puts two rules in the same deny list:

```text
Read(secrets/**)
Read(!secrets/public/**)
```

Claude Code still refuses the certificates. The second rule is a `!` negation, a gitignore-style exception carved out of deny or ask rules listed before it. Such a carve-out can't reopen a file inside a directory that a rule blocks as a whole. `Read(secrets/**)` blocks the entire directory, so `secrets/public` stays blocked along with the rest of `secrets`.

Aiko has two ways forward. She can move the certificates out of `secrets`, or replace the broad rule with narrower deny rules, such as `Read(secrets/keys/**)`, which matches only at that location.